A quiz generator for teachers takes one long textbook chapter and fires twenty requests to the Claude API at the same instant, each asking for a different question type. The developer marked the chapter for reuse, yet the simultaneous calls don't get the cheaper reads she expected.

Timing explains it. In prompt caching, where a stored prompt prefix is reused by later requests, a cache entry becomes available only after the first response starts. Requests launched together arrive before the entry is available, so they can't read it. To get cache hits on parallel requests, she should send one request first, wait for its response, and then send the remaining nineteen. With `cache_control` on the chapter block and an identical prefix in every call, those later requests can read the entry, which shows up in `cache_read_input_tokens` in the response usage.